Which model can a wind farm operator keep? Its planning agent uses Claude Mythos 5 and is moving to Amazon Bedrock (bedrock-runtime). Turbine output forecasts take minutes to compute, and planners want answers to other questions in the meantime.

Async tools cover that need, since the application marks the forecast call as running and supplies the result later. On Amazon Bedrock (bedrock-runtime) they work through InvokeModel only, not Converse, and not in AWS GovCloud. Under those conditions the supported models are Claude Fable 5.2, Claude Mythos 5.2, Claude Fable 5.1, Claude Mythos 5.1, Claude Fable 5, Claude Opus 5.6, Claude Opus 5.5, Claude Opus 5, Claude Opus 4.8, Claude Sonnet 5.6, Claude Sonnet 5.5, Claude Sonnet 5, and Claude Haiku 5.5.

Claude Mythos 5 is not one of them. To stay in the same family, the operator can switch to Claude Mythos 5.1 or Claude Mythos 5.2.